**Example prompt for a budget scenario comparison?**

*New to this. What would I actually type into Claude to get three budget futures charted together?*

Here is a prompt that works in a chat in the Claude app, written for a nonprofit that may lose a grant:

```
We might lose our $400K federal grant next year. Current budget is about $2.1M: Roughly 60% programs, 25% ops, 15% fundraising. Show me three scenarios side by side: We lose the grant, we stay flat, it grows a bit. I want to flip between dollars and percentages, and if I click a scenario give me the one-line version of what it actually means.
```

It covers the thing that might change, the total and split, the scenarios, the toggle and the click behavior. Swap in your own numbers.